Inconsistent loading of a script tag in a Zoom Virtual Agent integration may trace back to execution order being broken in certain third-party-link flows. The Zoom plugin's troubleshooting page "Common Drift and Breaks" says the `defer` attribute can have this effect. Depending on the lifecycle of the page, the remedy it offers is dropping `defer` from the tag or using `async`. The entry is headed "Script Tag Loads Inconsistently".